**Less code for long turns, with every request still billed**

Sending tokens back after each pause is optional work for a developer who uses an Anthropic SDK. The client can be built so that it makes the follow-up requests, up to a per-turn limit, and merges their output into a single response. The merge doesn't reduce billing: the Claude API charges for the first request and for every resuming one. The piece that enables this is the auto-resume helper for Resumable Messages (beta), passed at client creation.